# Briefing for a new operator: three questions before editing a live MCP tunnel

You have inherited a Claude Enterprise MCP tunnel, and someone wants its configuration altered. The task is called applying a change: edited values or config files go out to the running tunnel stack while interrupting as few calls as possible. Helm, Argo CD, `kubectl apply` (Kustomize included) and Docker Compose each have a way to do it. Three questions come before any of them.

**Is this a research preview tunnel?** Open the tunnel's page in claude.ai. Any one of these signs marks a research preview tunnel:

- a **Beta** badge
- a **Beta token**
- no **Connect tokens** section

If you see one, read the guidance on upgrading from research preview before you deploy anything.

**Is this an edit or a new release?** An edit to values or config files can go directly to the deployment steps for your tool. A new release starts with the upgrade procedure, which verifies the release and prepares it. The ordinary deployment steps come after that.

**Does the edit touch `networkPolicy`?** This question matters on Kubernetes. The egress policy and every other `networkPolicy` value take effect on the pods that are already running, at once. A mistaken egress rule therefore severs those pods' connections before any rollout check has a chance to run. Watching the rollout won't protect you here, so examine the rule carefully before you deploy it.